Authentication flows that the Model Context Protocol (MCP) Inspector exercises when connecting to protected servers tie the Inspector V2 Working Group to the Authorization IG. Discovery and metadata surfaces shown to Inspector users link it to the Registry WG. Client/app ergonomics and inspection workflows are common ground with the MCP Apps WG. Adopting SDK V2 in Inspector Core, the shared code that consumes the TypeScript SDK, requires coordination with the SDK WG.